A greeting-card app uses the Claude API in four places, and its developer hopes that sending less on each request will speed up all of them. One feature writes a verse in a single call. A chat is judged on how fast its opening reply appears. A design helper reassembles its history from a database summary every turn. A rhyme finder swaps very short messages.

A message thread lets calls after a conversation's first send only new messages, and it lowers time to first token (TTFT) as the client sees it on those later calls alone. It can't move the one-call verse writer, the wait measured on the chat's first call, or the helper that rebuilds history. For the rhyme finder's short prompts, the expected result is "can't tell". None of the four is a promising candidate.